**Porting an existing worker to Google Cloud means replacing it**

A team already running tools in its own sandbox through `ant beta:worker` or a Python, TypeScript or Go SDK helper cannot carry that worker to Claude Models on Google Cloud (Anthropic managed). None of those pre-built workers supports the platform, and the Console-generated environment key fails there as well. Self-hosting Claude Managed Agents (beta) is still possible with your own code, authenticated by Google Cloud credentials and talking straight to the Environments Work endpoints.